**Q: Last I checked, Claude gave you no way to see who's logged in to your account. Still true?**

That information is out of date. Previously there was no way to see which sessions were active on a Claude account, but session management now provides one, under Settings > Account in the Active sessions section ("Where you're logged in" in the updated Settings layout). With it you can:

- see all the devices and locations where your account is logged in
- spot unfamiliar sessions that might indicate unauthorized access
- revoke access by terminating suspicious sessions

Keep in mind that terminating a session logs the device out of your Claude account but not out of Claude Code.